Defenders who want a security agent of their own, without writing code, can use natural language to set its goals, define its data and control how it behaves. The tool for this spans building, testing, deploying and managing security agents. It is called AgentWorks, and it belongs to CrowdStrike Charlotte AI, the agentic security analyst offered on the Claude Marketplace.